Keeping design data private and secure is the benefit that the Autodesk Fusion listing in the Claude marketplace credits to where its server runs, namely on the user's own machine. The listing labels this feature "Local-only connection". The server in question is the Fusion MCP server, the piece that links Claude with a live Autodesk Fusion session.